A newsroom's publishing tool shows editors two buttons whenever its agent waits for permission to use a tool. The buttons work, but the developer has tried passing the verdict along as a chat message saying "go ahead".

Claude Managed Agents has a dedicated tool confirmation event for this. In the PHP SDK it is `ManagedAgentsUserToolConfirmationEventParams`, in the namespace `Anthropic\Beta\Sessions\Events`. Its `result` is `'allow'` or `'deny'`, and `toolUseID` is the ID of the paused tool-use event, the one whose `evaluatedPermission` is `'ask'`:

```php
use Anthropic\Beta\Sessions\Events\ManagedAgentsUserToolConfirmationEventParams;

// $event is the paused tool-use event; $editorApproved comes from the buttons
$client->beta->sessions->events->send(
    $session->id,
    events: [
        ManagedAgentsUserToolConfirmationEventParams::with(
            result: $editorApproved ? 'allow' : 'deny',
            toolUseID: $event->id,
        ),
    ],
);
```

It travels in the same `events:` array that carries user messages. This form needs PHP SDK 1.0.0 or later, since earlier versions require a `type:` argument on most `::with()` calls.